"Measured and decided" is the label that a Claude API preserved-thinking migration gives to a conversation edit with no append-only form, that is, no version that leaves already-sent content unchanged. Preserved thinking, on models such as Claude Fable 5.2, ties each thinking block to the history before it. For these edits the fix is a decision and not a code change. The team measures what the edit costs, chooses `"error"` or `"drop_block"` for `prefix_mismatch_behavior`, and sets the value explicitly. The report lists the setting and its cost so that nobody reopens the question.